Twenty-five dollars is the most a used-car marketplace wants one listing-audit job to cost. The job goes to a Claude Managed Agents (beta) coordinator, an agent that delegates to others, with dynamic workflows enabled so that it can work through hundreds of listings. The developer had planned a timer that kills the job, as a rough stand-in for a spending cap.

A session budget states the limit directly, and a coordinator with workflows on should be given one. With the Python SDK:

```python
session = client.beta.sessions.create(
    agent=orchestrator.id, environment_id=env.id, async_tools={"type": "enabled"},
    budget={"type": "limit", "max_list_cost": {"amount": "2500", "currency": "USD"}},
)
```

The `amount` is a string in cents, so `"2500"` means $25, and `"25"` would mean only 25 cents. Here `orchestrator` is the saved coordinator and `env` is the environment. No helpers are passed in the call, because the roster is resolved from the coordinator's `multiagent` config.